**Q: I came across something called Ex Parte in the Claude marketplace. What is it, and who is it meant for?**

Ex Parte is a plugin listed in the Claude marketplace, and its audience is people who already use Ex Parte Enterprise. Its subject is U.S. patent litigation. Once it is added, an Ex Parte Enterprise user can do three kinds of work from inside Claude: research that litigation, explore legal profiles, and read existing reports along with whichever source documents are available. The listing is addressed specifically to Enterprise users, so the plugin is a way for those customers to bring their Ex Parte research into Claude.